**Q: I assumed the EDPB and European Commission feeds need an API key. Do I have to register before adding them to reg-feed-watcher?**

No key is needed: the Regulatory Source Catalog for the reg-feed-watcher skill, in Anthropic's claude-for-legal regulatory-legal plugin, lists authentication as "None" for both. EDPB News, at `https://www.edpb.europa.eu/news/news_en`, offers two RSS feeds and covers guidelines, opinions, enforcement summaries and binding decisions. The European Commission Press Corner, at `https://ec.europa.eu/commission/presscorner/`, is available by RSS and email. It covers press releases, speeches and Q&As on the DSA, the DMA and AI Act implementing acts, with narrower sub-feeds by topic, and the catalog gives `ec.europa.eu/commission/presscorner/login/en` as the place to subscribe. These URLs were verified as of May 2026.